**Skeleton for consuming a Claude Managed Agents event stream in Rust? Which variants matter?**

Pull events with `try_next()` in a `while let` loop and match on `BetaManagedAgentsStreamSessionEvents` (beta). The variants below cover agent text, tool calls, the confirmations and results posted to the session, and status changes. The enum has other variants too, so finish with a `_ => {}` arm that ignores them.

```rust
use anthropic::types::beta::sessions::events::BetaManagedAgentsStreamSessionEvents as Event;

while let Some(event) = stream.try_next().await? {
    match event {
        Event::AgentMessage(message) => { /* show text */ }
        Event::AgentToolUse(call) => { /* answer if paused */ }
        Event::AgentMcpToolUse(call) => { /* answer if paused */ }
        Event::AgentCustomToolUse(call) => { /* your own tools */ }
        Event::UserToolConfirmation(echo) => { /* confirmation echoed */ }
        Event::UserCustomToolResult(result) => { /* call has a result */ }
        Event::SessionError(event) => { /* log, keep reading */ }
        Event::SessionStatusIdle(idle) => { /* check the stop reason */ }
        Event::SessionStatusTerminated(_) => break,
        _ => {}
    }
}
```

Here `stream` comes from `client.beta().sessions().events().stream(&session.id).await?`.